Enterprise Frontier Safeguards (EFS), the Anthropic offering that includes customer-owned storage for a workspace's Sealed Safety Data, is in beta. It is available under the customer's agreement with Anthropic. Examples of such agreements are the Internal use only terms, the Commercial Terms of Service (anthropic.com/legal/commercial-terms), and the Service Specific Terms (anthropic.com/legal/service-specific-terms).